Changing models can seem like a good moment to rewrite a system prompt or tidy up tools, but on the Claude API those should stay fixed along with all earlier messages. The sole exception is a move to a model that accepts no system messages, which any switch might select. Otherwise, edits risk a 400 error on Claude models with preserved thinking, where thinking blocks are tied to what preceded them. The test that catches such edits is the prefix check.